**Hook organization patterns in the plugin-structure skill**

The component-patterns reference of the plugin-structure skill, found in the plugin-dev plugin of anthropics/claude-plugins-official, names three patterns for arranging hooks, which Claude Code calls when a matching event occurs. Monolithic configuration keeps every hook definition in a single `hooks.json`. Event-based organization uses a separate file for each event type. Purpose-based organization groups the hook scripts by their function, for example security or quality.